So that the prompts "aren't toys," the six programs of the Building blocks code-along in `anthropics/cwc-workshops` all draw on one fictional incident: fourteen robotaxis stopping in-lane at Fell & Masonic in San Francisco, on a Saturday night shortly before a festival empties. The scenario is optional, and anyone working through these Anthropic workshop programs may replace the sample data with their own. The invented company that operates the cars is named Sutro.